Every morning, Lars merges main into his long-running refactoring branch. He noticed that Claude doesn't re-review the pull request after these merges, and he wants to know what decides it.

On github.com, Code Review, the managed service in which Claude reviews pull requests, can keep an earlier review's result instead of starting a new review. Two conditions must both hold:

1. The pull request still adds and removes the same lines. That is the case after an empty commit, a clean merge of the base branch, or a clean rebase.
2. Nobody has resolved the thread of an Important finding (a bug that should be fixed before merging) since that review.

Lars's clean merges leave his added and removed lines unchanged. As long as no one has resolved an Important thread, the earlier result can stand.